**Q: I'm browsing the Zoom plugin for Claude and see a use case called Recording & Transcription. What is it for?**

It explains how to download Zoom cloud recordings and how to access Zoom's automated meeting transcripts. The Zoom plugin is a partner-built Claude plugin in Anthropic's knowledge-work-plugins GitHub repository, meant for planning, building and debugging Zoom integrations, and this use case is one of its guides.

The guide works through two Zoom mechanisms: webhooks, which notify an app of events such as `recording.completed`, and the REST API, which the app calls to download the files. It names three purposes for retrieving recordings and transcripts this way: archival, compliance and further processing.